Claude's memory, in organizations that deploy Claude Desktop with their own model provider, stores what the user tells Claude rather than Claude's own findings. Claude is told to save private details, such as health, pay or a card number, only when the user asks. A private detail it already holds gets updated when the user says it has changed. On a request to forget something, Claude can permanently delete the memory holding it. Inside a Cowork project, deletion reaches only that project's memory.